Judged fields and uncompilable clauses are the two ways that the compiler in Anthropic's cookbook "Content policy enforcement with Claude" handles difficult policy text. The compiler is the stage where Claude turns policy clauses into rules. A clause that needs judgment, such as "no one who looks under 25", becomes a judged field, which gets answered during extraction, when each submission is read into typed fields. A clause that can't be checked at all is listed as uncompilable instead of being quietly dropped.